**Q: What do I get at the end of a full TRES Finance onboarding in Claude Code?**

A summary. Once all eight steps are done, or skipped where appropriate, the TRES Finance plugin's `tres-onboarding` skill tells Claude to wrap up using this template, with the placeholders filled in:

```
Onboarding complete for [Entity Name]!

Here's what we accomplished:
- Uploaded X wallets across Y networks
- Collected on-chain data
- Validated balances (note any outstanding issues)
- Reconciled gaps (note status)
- Configured cost basis strategy: [strategy]
- Exported and imported Z contacts
- Set up N rollup rules

The entity is ready to go in TRES Finance.
```

The recap covers wallet and network counts, data collection, the chosen cost basis strategy, and the numbers of contacts and rollup rules. It also notes outstanding balance validation issues and the status of reconciliation.